**Templating Guide: Generating the MCP Tunnel Compose File from Shared Blocks**

An infrastructure team that generates compose files from templates can break the programmatic-access file for MCP tunnels, in research preview on Claude Platform, into reusable pieces. The work is deciding which piece goes on which service.

**Hardening block: all three services.** `setup`, `cloudflared` and `mcp-proxy` each get `user: "65532:65532"`, `read_only: true`, `no-new-privileges:true` under `security_opt`, and `ALL` under `cap_drop`. Their images are referenced by digest. These settings are one reference approach, and your organization is responsible for adjusting them to its own security requirements.

**Runtime block: two services.** Only `cloudflared` and `mcp-proxy` carry this one:

```yaml
restart: unless-stopped
stop_grace_period: 30s
logging:
  options:
    max-size: "10m"
    max-file: "3"
```

**Image variable: two services.** `setup` and `mcp-proxy` run one and the same image, so a single template variable can hold it:

```text
us-docker.pkg.dev/anthropic-public-registry/images/mcp-proxy@sha256:d243d30642d39857a0579e465cb3b9bf3ae7c1141e83143bb6856777a31467a5
```

**Parts that stay separate.** The shared image does not make the two services interchangeable, and their volumes in particular should not be merged into one block.

| Setting | `setup` | `mcp-proxy` |
|---|---|---|
| Entrypoint override | `["/setup"]` | None |
| Data mount | `./data:/data` | `./data:/data:ro` |
| Config mount | None | `./config/mcp-proxy.yaml:/etc/mcp-gateway/config.yaml:ro` |
| Profile | `profiles: ["setup"]` | None |

A template that adds `:ro` to every mount would depart from the reference for `setup`, whose output goes to `/data`. One that strips `:ro` everywhere would loosen the proxy, which is given both its configuration file and `data/` as read-only.